The operator of a Go-based lab assistant for cybersecurity students sees an occasional log line saying that condensing a long session was declined. The log gives no hint of why, and she wants a reason to show on her dashboard.

Her service uses threshold compaction, a Claude Messages API beta (header `compact-2026-01-12`) that summarizes older context at a token threshold, with `pause_after_compaction` turned on. When safeguards block the summary, the response has the stop reason `refusal`, and the policy category is reported in `stop_details`. The Go and C# SDKs call that field `StopDetails`, while Java and PHP call it `stopDetails`.

A category is given only if there is one, so the dashboard code has to handle its absence. The `compaction` block is empty in this case (`Content` is `""` in Go), which means the service must continue from its original messages.